# Two storage settings, two kinds of evidence in EFS

A workspace that uses Enterprise Frontier Safeguards (EFS, in beta) on Claude Models on Google Cloud (Anthropic managed) points two settings at the same Cloud Storage bucket: **Sealed Safety Data storage** and **Safety Case and Transcript storage**. EFS applies to each request in that workspace, whichever model it calls. Setup ends with a check, which follows the two earlier parts (adding cloud resources, then turning on EFS for the workspace) and comes before any real traffic. That check looks in a different place for each setting.

| Setting | Where to look | Expected result |
| --- | --- | --- |
| **Sealed Safety Data storage** | The bucket, in your organization's folder under `safeguards-data/slab/` | New objects arrive after test requests |
| **Safety Case and Transcript storage** | Claude Console, Workspaces page, with the workspace selected | **Cases, transcripts** under **Data retention** shows your bucket |

The first row needs traffic. You send test requests, free of sensitive data, to the new workspace and watch the bucket for objects. What arrives is Sealed Safety Data, and it is no evidence that Transcripts or Safety Cases are reaching the bucket. A team that stops after seeing these objects has done only part of the check.

The second row is read directly in the console. When **Cases, transcripts** isn't displayed, or names something other than your bucket, get in touch with your Anthropic account team and leave real traffic where it is.

The first row has two further conditions. Only test requests go to the workspace until 10 minutes after the first new object arrives. New objects also don't confirm the change if another workspace is already sending data to that bucket, in which case the account team should be asked before real traffic starts.